**A Tour of the HTTP Endpoints Behind Agent Skills**

An integration that uses Agent Skills on Claude Platform touches a small set of paths. This walkthrough covers what each requires and which restrictions come with it.

**Stop 1: `/v1/messages` with `skills`.** This is where Claude puts a Skill to work through the Messages API. Two things go into the request. The `container.skills` list needs an entry for every Skill, and each entry gives that Skill's `type` and its `skill_id`. The code execution tool has to be included as well.

**Stop 2: `/v1/skills`.** This path is the Skills endpoint itself, separate from the Messages calls in which Skills are used.

**Stop 3: the skill version download endpoint.** It downloads a specific version of a Skill:

```http
GET /v1/skills/{skill_id}/versions/{version}/content
```

The path takes two values, the Skill's `skill_id` and the `version` to retrieve. Microsoft Foundry does not support this call, so code that must also run against Foundry cannot rely on it.

**Data handling along the route.** Agent Skills are not eligible for zero data retention (ZDR), and Anthropic retains Skill data under its standard policy. They are not HIPAA eligible either. Each of these statuses covers `/v1/skills` and also `/v1/messages` requests that use `skills`, so the ineligibility applies when a Skill is used in a message and when a client works with the Skills endpoint directly.